Coach Renato prepares eating plans for amateur runners with Claude's help. The plans keep leaving gaps: one omits meal times, another measures rice in "handfuls," and a third slips cheese into a dairy-free week.

Output quality guidelines, a numbered list of what the response must contain, are the technique for this. The Claude Academy course Building with the Claude API added these six to its meal planning prompt:

```
Guidelines:
1. Include accurate daily calorie amount
2. Show protein, fat, and carb amounts
3. Specify when to eat each meal
4. Use only foods that fit restrictions
5. List all portion sizes in grams
6. Keep budget-friendly if mentioned
```

Renato's three complaints match items 3, 5 and 4. Item 6 is conditional and applies only when a budget is mentioned. In the course's testing, adding the list lifted that prompt's evaluation score from 3.92 to 7.86.